Lucia's market-research agent was refused while it was partway through a run of server-side tool calls. She resent the identical request to an eligible fallback model with the code from the refusal and got a 400 saying the token must be redeemed by continuing the partial response.

This is a rule of `fallback_credit_token` in the beta Claude Messages API. The token comes from a refusal's `stop_details` and gets the retry's cache-creation tokens for the previously warm prefix billed at the cache-read rate. A token minted in the middle of a server-tool loop, where the partial content was continuable, may only be redeemed with the appended-assistant form.

Lucia should retry with the original body plus one `assistant` message holding the partial text (trailing whitespace stripped from the final text block) and the paired server-tool blocks streamed before the refusal. Redemption must still happen within 5 minutes of the refusal.